A developer who wants to watch a Claude Managed Agents session unfold, and step in when needed, can do so from a terminal. The earlier transcript appears first, and new activity arrives live as the agent proceeds. Three kinds of intervention are available: sending a message, interrupting the agent, and approving or denying a pending tool call. The ant CLI command that provides this for an existing session is `ant beta:sessions connect`, available from CLI version 1.32.0.